**Decision guide: Claude.ai or Claude Code for responsive layout work**

Anthropic's article "Build responsive web layouts" (October 10, 2025) assigns its two tools to different situations.

**Choose Claude.ai for a prototype, for learning, or for boilerplate.** It needs no setup. A developer describes the layout, such as a three-column card grid that stacks on mobile, and receives complete HTML and CSS with viewport configuration and media queries. In the article's landing page example, the output included this tag:

```html
<meta name="viewport" content="width=device-width, initial-scale=1.0">
```

It also had a fixed header (`position: fixed; top: 0; width: 100%; z-index: 100`) and a `.feature-grid` set to `display: grid` with `grid-template-columns: 1fr`. Media queries changed that grid to `repeat(2, 1fr)` at `min-width: 768px` for tablets and up, and to `repeat(3, 1fr)` at `min-width: 1024px` for desktop.

**Choose Claude Code for an existing codebase.** It is the article's recommendation when responsive issues span multiple stylesheets or affect the whole application. Browser-based tools don't work the way it does: Claude Code explores the project file structure, identifies viewport-specific problems across multiple files and proposes fixes that keep the existing architecture. It implements targeted fixes directly in the files. The article lists npm installation and API access as requirements, and gives an install command followed by a launch command to run in the project:

```
npm install -g @anthropic-ai/claude-code
claude
```

The article's Claude Code example was a product dashboard on tablets, with navigation overlapping content, cards failing to reflow and a sidebar pushing main content off-screen. Claude Code handled it in four steps: audit existing layouts, implement targeted fixes, verify the fixes work, and test across viewport ranges.